An Ohio lawyer defending a contractor wants a proof chart, but he fears a generic list of elements will not match what his state's juries are told. The claim-chart skill in the litigation-legal plugin of Anthropic's claude-for-legal GitHub repository builds in a check for this in civil mode.

Before mapping any evidence, the skill tells Claude to confirm the element list with the user. For Delaware, New York and California matters it offers the state formulation proactively. For any other jurisdiction, Claude is told to ask: "Does your jurisdiction's pattern instruction add / drop / reword any of these?" If the answer is yes, Claude uses the user's version. The reason is that the skill's template library is only a baseline, and the controlling pattern instruction or statute controls. The Ohio lawyer answers the question with his state's wording, and the chart is built on those elements.